A pull-request review bot uses the advisor tool, through which Claude consults an advisor model, whenever a change looks risky. The advice often runs to many paragraphs when a brief verdict would do. Reviews post late and the output token cost climbs.

On June 2, 2026, the advisor tool gained a `max_tokens` parameter that capped the advisor model's output for each call. It reduced latency and output token cost for workloads that did not need full-length advisor responses, which describes this bot.

Placement matters: the cap is `tools[].max_tokens`, set on the advisor tool's definition inside the `tools` array. Because the limit applies to each call, a review that consults the advisor three times is capped three times separately. A workload that depends on complete, detailed advice is not the case that the parameter was meant for.